**Q: When I summarize a long text chunk by chunk with Claude, I have to use the same model for every call, right?**

No, the two stages can use different models. The meta-summarization example in the Claude Cookbook guide "Summarization with Claude" (August 7, 2024) does exactly that in Python. Meta-summarization means summarizing pieces of a text separately and then merging those summaries. The interim summaries of the individual chunks use Haiku, with the model ID `claude-haiku-5-5`. The final combined summary uses Sonnet, with the model ID `claude-sonnet-5-5`. In practice, the per-chunk summarization function receives `model="claude-haiku-5-5"` for every chunk, and the single `client.messages.create` call that merges the chunk summaries sets `model="claude-sonnet-5-5"`.